A person's work tends to be spread across files on a computer, cloud services and web pages. Anthropic's product guide for Claude Cowork says the product reaches all three of these: folders and files stored locally, cloud apps that have been connected (Slack and Google Drive, for example), and the browser by way of Claude in Chrome. Meeting work in the places it already lives is how the guide explains its phrase for Claude Cowork, "the place where work gets done."